An observability engineer wants usage telemetry from her company's Claude apps gateway sessions to land straight in the team's collector. She also wants data from Claude Desktop users to be attributable to people and groups, as terminal data already is.

Claude Code 2.1.265, released September 8, 2026, addressed both wishes. Claude apps gateway sessions were changed to export OpenTelemetry directly to a collector that the gateway's managed settings name in `OTEL_EXPORTER_OTLP_ENDPOINT`, instead of sending it through the gateway's relay. She names her collector in that variable in the gateway's managed settings. Sessions without a named collector still use the relay. The same release added `user.email` and `user.groups` to the telemetry that Claude Desktop and Cowork send through a Claude apps gateway, matching terminal sessions.